A regional bakery chain runs two clusters that link Claude to its ordering tools, and both pull from the chain's own registry. The shop cluster uses unmodified copies. The head-office cluster sits behind an outbound gateway and uses images rebuilt for it. Can one Helm values file be the model for both?

Nearly. For the Claude Enterprise MCP tunnel stack, both clusters list the pull Secret under `imagePullSecrets`. For plain copies, set `repository` and nothing else, so that the chart's digests apply:

```yaml
gateway:
  image:
    repository: <your proxy copy>
tunnel:
  client:
    image:
      repository: <your tunnel client copy>
```

The head-office cluster differs in one key. Images that you built for a forward proxy also need `digest` under `gateway.image` and `tunnel.client.image`. An upgrade keeps those pinned digests, so rebuild on the new release and pin again before upgrading.